Maren runs a small event-planning business and keeps her client briefs, vendor lists and budget tables in Superhuman Docs. She also uses Claude to think through proposals, and she wants to know whether the two can work together so that her material is available while she chats.

The Claude marketplace lists a plugin named Superhuman Docs, at claude.com/marketplace/plugins/superhuman-docs. Its tagline is "Create, search, update docs and tables". According to the listing, the plugin connects Claude with Superhuman Docs to bring a user's docs, tables and data into their AI workflow, which matches Maren's case, since her briefs are docs and her budgets are tables. To set it up, she opens the listing page and selects "Add to Claude", a link that opens in a new tab.